Lukas is building a desktop client that connects to many Model Context Protocol (MCP) servers, each with its own login service. When the browser returns with an authorization code, his client has no check on which service sent it.

MCP authorization builds on RFC 9207, Authorization Server Issuer Identification, which is the specification to read here. An authorization server is the service that authenticates the user and issues tokens. MCP's OAuth flow for HTTP-based transports handles the issuer in three steps:

1. The client records the issuer before it opens the authorization URL in the browser.
2. After the user logs in and consents, the authorization server redirects with the code and `iss`.
3. The client validates `iss` before it exchanges the code for an access token.

As a client builder, Lukas should also read about mix-up attacks in MCP's Security Best Practices.